After a dependency update, a real-estate photo cataloguer's worker crashes at startup. The code still passes a setting, copied from an older project, that let the agent's file tools roam anywhere on disk so that they could reach `/data/photos`.

That setting is `unrestricted_paths`, and the SDK tooling for self-hosted Managed Agents (beta) workers no longer accepts it. Passing it raises an error. The replacement is to name the needed directories in `allowed_roots` (also spelled `allowedRoots` / `AllowedRoots` across SDKs).

`AgentToolContext`, the SDK's context object for tools, confines `read`, `write`, `edit`, `glob` and `grep` to the working directory plus whatever `allowed_roots` lists. The developer removes `unrestricted_paths` and adds `/data/photos` to `allowed_roots`. The removal concerns the SDK option; the `ant beta:worker poll` command still lists a separate `--unrestricted-paths` flag.